**`claude --agent <name>`**

The `--agent` flag starts a Claude Code session in which the main thread itself takes on a subagent's tool restrictions and model:

```bash
claude --agent code-reviewer
```

It accepts built-in subagents too, such as `Explore`, the built-in agent for searching and analyzing codebases. To confirm that the agent is active, look at the startup header, where its name appears as `@<name>`.